Two charts at a food-delivery company disagree. The order-help bot's token chart shows steady heavy use, while its cost chart sits near zero except during the dinner rush. The company has a Priority Tier commitment.

Both charts are right. In the Usage and Cost Analytics API (beta), requests served under the commitment appear on `GET /v1/organizations/analytics/usage` with `service_tier: "priority"`, yet they add zero token cost to `amount` and `list_amount` on `GET /v1/organizations/analytics/cost`. The commitment covers them, and its fee is billed separately and isn't in this data.

Two kinds of charge still show up. Requests beyond the committed capacity are served and priced at the standard tier, which would explain a rush-hour bump. Web search on priority requests is billed at the standard rate. Grouping by `service_tier` separates the tiers, and a full spending figure needs the commitment fee added from elsewhere.